Server tools in the Claude API, such as `web_search` and `code_execution`, run on Anthropic's infrastructure and normally hand results to the developer directly, with no execution to handle. One case breaks that rule: Claude calls the server tool in the same group of parallel tool calls as one of the developer's client tools, which are tools that run in the developer's application.